**Does the watermark trade accuracy for traceability?**

*I build a tutoring app where explanations have to be clear and say exactly the right thing. I always assumed watermarking means the model gives up a bit of precision or fluency. Is that a cost I'm paying with Claude?*

No, that assumption doesn't apply to Anthropic's text watermark. Text from supported Claude models carries the watermark while three properties stay unchanged: what the text means, how good it is, and how easy it is to read. An explanation for your students is not made less precise, weaker, or harder to follow by being watermarked.

The watermark also adds no tokens or hidden characters, so your app can display the responses with the same handling code it already uses.